**The sandbox switch as the client sees it**

In self-hosted Claude Managed Agents, a turn and a sandbox have separate lifetimes. A sandbox is where the agent's commands run, and on Kubernetes and Docker Compose it lasts about 1 hour. When that time is up it stops, whether or not the agent has finished the turn. The limit is fixed, and no setting changes it.

The turn itself survives. It continues in a new sandbox, which usually starts within about 2 minutes on Docker Compose and within about 6 minutes on Kubernetes. The client is not told, because no event marks the switch. An application therefore cannot wait for a signal and then run recovery steps, and one that treats a few quiet minutes as a failed turn may be reacting to an ordinary replacement.

What happens to the tool call that was in progress depends on approval. A call that the client did not approve starts over from the beginning in the new sandbox. A call that the client approved is not repeated and returns an error. Code that approves tool calls should expect that error as a possible outcome of a long turn. For the other calls, the concern is repetition: a script that posts a comment to an issue tracker and is cut off partway can post it a second time, so commands that do harm when run twice are best avoided.

Since the client cannot see the switch and only some of the work carries over, preparation belongs in the agent's task. During a long turn, the agent should upload or push its work at intervals and not save it all for the end.